Declaring a memory store for agents in Terraform can take just two arguments: a name and a description of the contents. The Anthropic Terraform provider's documentation illustrates this with sample values for a store of team runbooks.

```terraform
resource "anthropic_beta_memory_store" "example_beta_memory_store" {
  name        = "team-runbooks"
  description = "Runbooks the agent reads before acting and extends with what it learns."
}
```

Nothing besides `name` and `description` appears in the block, whose local label is `example_beta_memory_store` and whose resource type is `anthropic_beta_memory_store`.